The allowlist, out-of-band and well-known paths are alternative ways of verifying a webhook endpoint in SEP-3415, the Model Context Protocol (MCP) Events Extension (created 2026-10-05, status Final). Endpoint verification is mandatory before a server activates delivery, and it can be done through a consent handshake at runtime. These three paths cover receivers for which that runtime handshake is awkward. The proposal's examples are dashboard-registered apps and gateways that can prove control of their origin.